**Getting newly selected content into Cowork events**

To receive prompt text from a chat or Cowork cloud session that began while **User prompts** was clear, start a new chat or session, because the existing one won't gain it. Sessions that run on a user's computer and are already underway can also hold on to their original selection after an admin saves a different one. Both behaviors concern the Content capture checkboxes, which Team and Enterprise organizations use, where their Data and privacy settings show them, to choose the content of Cowork's OpenTelemetry events.